**`/fast` as a gateway rollout check**

`/fast` is the Claude Code command to run while verifying an LLM gateway rollout in an organization that uses fast mode. Run it in a `claude` session on a developer machine and see whether it reports fast mode as unavailable or disabled. Either report comes with a message to look up, and the guidance on using fast mode behind proxies and LLM gateways pairs the messages with their fixes.